A geology consultancy's core-sample reporting tool runs on Claude Mythos 5.1. A new engineer looks for a prompting page with that name in its title, finds none, and assumes that only general advice exists.

Model-specific guidance does exist, under the Claude Fable name. Each Claude Mythos model shares a prompting guide with the Claude Fable model of the same number:

| Model in use | Guide to read |
| --- | --- |
| Claude Mythos 5.2 | Prompting Claude Fable 5.2 |
| Claude Mythos 5.1 | Prompting Claude Fable 5.1 |
| Claude Mythos 5 | Prompting Claude Fable 5 |

The engineer should open Prompting Claude Fable 5.1 first, which describes differences from Claude Fable 5, and then read the general prompting techniques. If the tool later moves to Claude Mythos 5.2, the matching guide changes to Prompting Claude Fable 5.2.